Take every task, divide its result in one configuration by its result in the other, and pick the median of those ratios. That procedure yields the typical-task figure in Anthropic's elapsed-time experiments with Claude Opus 5.5 on the Claude API. The durations being divided span an attempt's first request through the finish of any agent's final request, tool execution included. Since tool speed in the test harness differs from what a developer will see, the results appear as ratios and not as minutes.